**Collecting form values before the PDF viewer opens**

For a simple PDF form with clear labels, the values can be gathered up front, so that the document already carries them when it first appears. The server finds the form fields, asks the user for each value while the viewer is still unopened, and then the completed PDF is shown. In the PDF Viewer plugin's `/pdf-viewer:fill-form` command, this is the user-driven approach, and Claude triggers it by calling `display_pdf` with:

```
elicit_form_inputs: true
```